Six environment variables cover the configuration of a Zoom Meeting SDK integration built in Unreal. The signing identity and server-side signing secret are `ZOOM_SDK_KEY` and `ZOOM_SDK_SECRET`. The meeting's identifier and passcode are `ZOOM_MEETING_NUMBER` and `ZOOM_MEETING_PASSWORD`. The signature role is `ZOOM_ROLE`, and the host authorization token is `ZOOM_ZAK`. This list comes from the Unreal Meeting SDK environment variables reference in the partner-built Zoom plugin, a Claude plugin kept in the anthropics/knowledge-work-plugins repository on GitHub.